**Can I just grab the learner workbook file and send it to my teachers right away?**

Work through it yourself before you do. The intended order for trainers in Claude Academy's AI Fluency for pK-12 Train the Trainer course is to try the learner workbook first and download it for your learners second. The workbook appears directly on its course page, so you can go through the warm-up reflection, the core 4D activities, the delegation matrix and the closing commitment there. Once you've done that, use the buttons at the bottom to download a copy for the people you train.